# The Organizations endpoints of the Claude Compliance API

The Claude Compliance API groups a set of endpoints under the path `/v1/compliance/organizations`. They all use the GET method, and they move from the broad question of which organizations exist to narrower questions about a single organization.

The broadest request is `GET /v1/compliance/organizations`, which lists the organizations under the parent organization. It carries no identifier in its path. Its response type is `OrganizationListResponse`, an object that holds information about an organization.

Narrower requests add a path parameter, which is a placeholder written in braces that the caller replaces with an actual identifier. To see who belongs to one organization, a caller sends `GET /v1/compliance/organizations/{org_uuid}/users`. That request lists the current user members of the organization.

Compliance Roles are reached one level down from the organization in the same way. `GET /v1/compliance/organizations/{org_uuid}/roles` lists an organization's Compliance Roles, and adding a role identifier, as in `GET /v1/compliance/organizations/{org_uuid}/roles/{role_id}`, retrieves one of them.

```
GET /v1/compliance/organizations
GET /v1/compliance/organizations/{org_uuid}/users
GET /v1/compliance/organizations/{org_uuid}/roles
GET /v1/compliance/organizations/{org_uuid}/roles/{role_id}
```

The name of the placeholder for the organization is not the same across the whole group. The users, user_preferences and roles endpoints write it as `{org_uuid}`. The settings and security_posture endpoints write it as `{organization_id}`.